A desktop engineer at an architecture studio looks after Windows 11 laptops for the project managers and Macs for the designers. Before deploying Claude Desktop on 3P with Microsoft work accounts, he wants to know which piece of software on each machine will perform the sign-in, and whether he has anything to install.

That piece is the OS identity broker, the operating system's built-in Microsoft sign-in component, which Claude Desktop on 3P can use for Microsoft Entra ID sign-in. On Windows it is Web Account Manager (WAM), which ships with Windows 10 and later, so the laptops already have it. On macOS the broker comes from two parts working together: the Intune Company Portal app and the Microsoft Enterprise SSO plug-in. The designers' Macs therefore need Company Portal installed, along with an Extensible SSO configuration profile pointed at that plug-in.